**How to Set Up Claude Code for Performance Work**

Claude Code is an agentic coding tool that runs in the terminal. Anthropic's October 6, 2025 article "Optimize code performance quickly" says that it analyzes performance patterns across a whole project and implements optimizations directly in multiple files. These steps follow that article's instructions.

**1. Install it with npm.**

```
npm install -g @anthropic-ai/claude-code
```

**2. Choose where to run it.** In a large codebase, the article advises working inside performance-critical directories such as `api/` or `core/`. This keeps Claude Code from analyzing static assets or configuration files that have no effect on performance.

**3. Launch it in the project.**

```
claude
```

**4. Ask how the code can be optimized.** Anthropic's claim is that Claude Code autonomously analyzes the entire codebase and correlates recent changes with performance degradation. Its recommendations are said to address root causes rather than symptoms.

**5. Request a fix together with a measurement.** The article's sample prompt is:

```
> Optimize this payment processing function and benchmark results
```

After it has identified bottlenecks, Claude Code is described as building a step-by-step workflow that generates tests, validates the improvements and prevents regressions. It can also write benchmark code to help measure the gains.

**6. Look for repeated patterns.** According to the article, Claude Code notices inefficiencies that recur and proposes architectural improvements that address several bottlenecks at once. The three it lists are connection pooling, strategic caching and optimized database query patterns.